# Troubleshooting Claude Code: "ANTHROPIC_FOUNDRY_RESOURCE must be a Foundry resource name"

**Symptom.** Claude Code is configured for Microsoft Foundry. It starts without complaint, but this text appears where Claude's reply should be:

```text
API Error: ANTHROPIC_FOUNDRY_RESOURCE must be a Foundry resource name (2-64 letters, digits and hyphens, not starting or ending with a hyphen, such as my-resource), not a URL or host name. To use a full URL, set ANTHROPIC_FOUNDRY_BASE_URL instead.
```

**Cause.** The environment variable `ANTHROPIC_FOUNDRY_RESOURCE` holds something other than a bare resource name, such as the endpoint URL or its host name. Claude Code rejected the value before it sent a request. The message is not a startup warning, so a clean start does not show that the value is valid.

**What counts as valid.** A resource name has 2-64 characters, uses only letters, digits and hyphens, and neither begins nor ends with a hyphen. In the endpoint `https://my-resource.services.ai.azure.com/anthropic`, the resource name is `my-resource`.

**Fix A: keep the variable and shorten the value.** Set it to the name alone, then restart Claude Code.

```bash
export ANTHROPIC_FOUNDRY_RESOURCE=my-resource
```

**Fix B: supply the whole URL.** Put the URL in `ANTHROPIC_FOUNDRY_BASE_URL`, remove the resource variable, and restart Claude Code.

```bash
unset ANTHROPIC_FOUNDRY_RESOURCE
export ANTHROPIC_FOUNDRY_BASE_URL=https://my-resource.services.ai.azure.com/anthropic
```

The removal in Fix B is required, because Claude Code accepts only one of the two variables.